Devraj, who looks after software for a mid-sized bookkeeping firm, has been asked to prepare things so the team can post clients' till sales to their ledgers through Claude. He wants to know what must exist before anyone starts.

The Numbers Game – Square plugin, listed in the Claude marketplace as NumbersGame MCP Square, has two prerequisites. First, the firm needs a Numbers Game account, and the Square connector in that account must be switched on. Second, a Square account must be connected to a company. Adding the plugin to Claude is therefore only part of the setup. Devraj checks that the connector is on and that the client's Square account is linked to a company, since the plugin requires both to book Square activity into QuickBooks Online or Xero.